**Q: We're moving Claude traffic to a partner cloud. Will our test that asserts on `anthropic-thinking-prefix-mismatch` keep passing?**

It may fail, and the assertion was unsafe before the move too. That response header carries a diagnosis of a preserved-thinking break, but a partner cloud's proxy is not guaranteed to forward it. Anthropic has not published the header, so it may change or stop without notice. It appears only on some responses that report a dropped `thinking` block or return a 400 with `prefix_mismatch_behavior` set to `"error"`, and it can be missed on streamed responses. Use it when it is there and never depend on it. Detect breaks by diffing consecutive requests, and confirm them with `input_transformations` (beta header `thinking-binding-controls-2026-08-01`).